Leaving your Anthropic account in the Claude Code extension for VS Code has a cost: saved MCP server logins and plugin secrets are lost as well. That action is the **Sign out** entry, found by typing `/` in the prompt box. The same menu lets you check the current account with **Status** or log in with a different one through **Switch account**. Users of a third-party provider such as Amazon Bedrock won't see **Sign out**, and usually won't see **Switch account** either.